Set up CMEK on Claude Platform on AWS is the procedure for organizations whose Claude Console sidebar displays **Account managed by AWS**. It takes the place of the standard steps for configuring customer-managed encryption keys (CMEK) with AWS KMS, in which a key policy grants Anthropic's IAM role access to the customer's key. An organization that sees this sidebar text follows the Claude Platform on AWS procedure.